**Token totals from Claude OpenTelemetry spans look too high**

*I built a dashboard that adds up token usage over every span the Claude API exports. The number is far bigger than I expected. What am I doing wrong?*

You're counting the same tokens repeatedly, because one request's usage can appear on several of its spans. Sum `gen_ai.usage.input_tokens` and `gen_ai.usage.output_tokens` on a restricted set only. Among the spans that the API emits, that set is:

- `anthropic.model_request`
- `anthropic.compaction`
- `anthropic.session.outcome_evaluation`

Leave every other API span out of the sum, including the `anthropic.messages.create` server span and `anthropic.session.turn`. Spans from the Anthropic SDK have their own rule: the `anthropic.messages.create` span of kind `CLIENT` counts only for requests that have no API spans.